After a merger, a fintech company's admin has code on a self-hosted GitLab server and on GitHub Enterprise. He connected the GitLab side with a token and expects to repeat the same form for GitHub.

Claude Tag treats the two services differently:

| | GitLab | GitHub |
| :- | :- | :- |
| Authentication | A service account's personal access token | The Claude GitHub App, installed separately |
| Self-managed | Hostname under **Advanced > Allowed websites** | GitHub Enterprise setup |

On GitLab, he pastes the service account's token into the connector form and adds his server's hostname on the **Advanced** tab. On GitHub, authentication comes from the Claude GitHub App, which has its own installation, and his self-managed instance follows the GitHub Enterprise setup instead of the hostname step that he used for GitLab.